**`"evaluation": {"type": "always_ask"}` on the event stream**

`"evaluation": {"type": "always_ask"}` identifies the policy behind a paused call on the Claude Managed Agents (beta) event stream. It appears together with `"evaluated_permission": "ask"`, the outcome of the permission check. The relevant fields of a paused `bash` call look like this:

```json
{
  "type": "agent.tool_use",
  "name": "bash",
  "input": {"command": "pip install -r requirements.txt"},
  "evaluated_permission": "ask",
  "evaluation": {"type": "always_ask"}
}
```

Write the client so that an unfamiliar `type` in `evaluation`, or an unfamiliar `reason_code`, does not break it.